The Find Your Great connector on the Claude marketplace gives Claude read-only access to a user's Find Your Great record, which is the account of accomplishments that the product builds from Slack, GitHub, Linear and meetings. With that access in place, the user can ask Claude about their own work in plain language instead of reconstructing it from memory.